Product manufacturer is one of six EU AI Act roles that the cold-start-interview skill of the ai-governance-legal plugin lists for users unsure of their position. In the skill's description, a product manufacturer puts an AI system into a product under its own name or trademark. The skill adds that such a company is treated as the provider for that product.